# Decision guide: Claude Code couldn't load the cloud-session policy

Some Claude Code messages mean that your organization's policy for cloud sessions couldn't be loaded. The wording depends on the state of the policy request and on where you ran the command.

| Situation | Message opens with | Response |
| :- | :- | :- |
| Request hasn't finished | `Couldn't verify your organization's policy for cloud sessions.` | Check the network and try again |
| Command inside a session | Same opening | Check the network, restart Claude Code, try again |
| Request failed, command from the shell | `Cloud sessions aren't available:` | Fix the named cause and rerun |

**An unfinished request** produces the full text `Couldn't verify your organization's policy for cloud sessions. Check your network connection and try again.`

**Inside a session**, commands such as `/teleport` and `/web-setup` use the `Couldn't verify` opening even where the shell would name a cause. The second sentence becomes `Check your network connection, then restart Claude Code and try again.`

**A failed request** is explained when you start, resume, or message a cloud session from the shell with a flag such as `--cloud` or `--teleport`. With no route to the API, you see:

```text
Cloud sessions aren't available: couldn't reach api.anthropic.com to load your organization's policy. Check your network or proxy.
```

Other causes include an HTTP 403 refusal from a proxy, a server error, and credentials the API didn't accept. Do what the cause calls for, such as checking the proxy or unsetting the named credential.

**Check the version.** Before v2.1.296, failed requests also printed `Couldn't verify`, so on those versions the message does not separate an unfinished request from a failed one.